Returning from lunch, a QA engineer opens the list of past Claude Code sessions and wants to recognize the one he left an hour ago by what he last asked. Claude Code 2.1.69 changed the `/resume` picker to show the most recent prompt; it previously showed the first one. That change also resolved some titles appearing as `(session)`. A second change affects what he sees after the conversation has been compacted, meaning condensed into a summary. Resuming after compaction no longer produces a preamble recap before continuing, so the work picks up without that introductory retelling. He types `/resume` and looks for his latest prompt in the list.